Version 2 of a subtitle-timing agent works well, and the later edits are experiments. A developer at a video-captioning service is about to resave the lead agent and wants it to keep calling the proven one.

Claude Managed Agents (beta) lets a `predefined_agents` entry, a reference to a previously created agent inside the `multiagent` block, name an exact version:

```json
{ "type": "agent", "id": "agent_01Lm4cV8yQ2tNs7XbKdR5h", "version": 2 }
```

Leaving out `version` behaves differently. The form `{"type": "agent", "id": agent.id}`, and its shorthand, the ID alone as a string, pin to whatever version is latest when the lead agent is created or when an update sends the list. Resending an unversioned entry would thus pick up the newest experiment, while an update that omits the list keeps the existing pins.

These lists are part of the `multiagent_20261001` type, which isn't available on Amazon Bedrock.